**How a Bash `if` pattern is matched in Claude Code hooks**

A Bash pattern in the `if` filter of a Claude Code hook handler is compared against the parts of the command Claude is invoking. Leading `VAR=value` assignments are stripped first, every subcommand is checked, and commands inside `$()` and backticks are checked too.

| `if` pattern | Bash command | Hook runs? |
| :- | :- | :- |
| `Bash(git *)` | `FOO=bar git push` | yes |
| `Bash(git *)` | `npm test && git push` | yes |
| `Bash(rm *)` | `echo $(rm -rf /)` | yes |
| `Bash(rm *)` | `echo $(date)` | no |